The refund-request example in the ticket-deflector skill, part of Anthropic's Small Business plugin, follows a fixed order once the customer's email is forwarded. The transaction is looked up in PayPal, and then the contact is looked up in HubSpot. A reply is drafted for the owner to review, and the owner approves it. Refund approval is requested separately. After that the reply goes out via Gmail and a HubSpot note is logged, and a short report closes the run.